Priya maintains deployment tooling for a logistics company. A config file mentions an identity called `svac_01SDCCSbTxrXDpWc1phhtcfK`, and she wants to see the details of that one identity without digging through anything else.

The Claude API has an endpoint for this job. Get Service Account, `GET /v1/organizations/service_accounts/{service_account_id}`, retrieves a single service account by its ID. A service account is a named non-human identity within the caller's organization. Priya puts the ID at the end of the path and sends a GET request:

```bash
curl https://api.anthropic.com/v1/organizations/service_accounts/svac_01SDCCSbTxrXDpWc1phhtcfK \
    -H 'anthropic-version: 2026-10-21' \
    -H "Authorization: Bearer $ANTHROPIC_API_KEY"
```

The bearer value has to be an OAuth access token with the `org:admin` scope, because this endpoint does not accept Admin API keys. The response is a `BetaServiceAccount` object describing that account.